Careful about her records, bookkeeping-firm owner Helen approved an outside lookup of company details for her HubSpot prospects. Now she asks whether those details will be saved into her CRM.

They will not be saved by the lead-triage skill in Anthropic's small-business plugin. That skill tells Claude never to write enriched fields, the values looked up through Apollo or Clay, back to the CRM from that skill. The values are used for scoring: company fit is calculated with the same table used for an associated company, and those rows are marked "fit from enrichment" in the caveats.

If Helen wants the company records created, the skill directs Claude to offer a `crm-autopilot` hygiene run afterward, behind that skill's write gate.